After a customer has approved a developer's OAuth app for Linked billing, the feature that lets their Claude organization pay for usage in the product, their organization remains tied to that app. The tie lasts until the customer decides to end it or the developer does. Claude Platform OAuth, which is in beta, calls this lasting link a connection, and one approval from the customer is what brings it into being.